Claude Enterprise's legacy reports sit under `/v1/organizations/analytics/` and number four: `usage_report`, `cost_report`, `user_usage_report` and `user_cost_report`. Their time limits match those of the beta Usage and Cost Analytics endpoints. The earliest date is 2026-01-01, the lookback is 456 days, and data is delayed by 4 to 24 hours. They therefore add nothing for same-day reads or for dates before 2026.